`block.type == "text"` is the filter that Anthropic's Python ticket classifier applies to `message.content`, the content blocks of a Claude API response. A generator expression yields the text of each block that passes the filter, and `next()` takes the first one. Its second argument, `""`, is the fallback when the response has no `text` block. The result is stored as `summary_and_intent` for later parsing.

```python
summary_and_intent = next(
    (block.text for block in message.content if block.type == "text"), ""
)
```